**I learned that the Claude API never keeps a conversation and that you always upload the whole transcript. Still accurate?**

That describes the default, but it is no longer the only option. The Messages API is stateless by default. Message threads, a beta feature, let the API keep the conversation so that each later request sends only the new messages.

Treat a thread as a convenience, because it is best-effort and short-lived. Plan for expiry 5 minutes after the last response that the API stored, and deletion no more than 1 hour after last use. Your application should still store its own copy of the conversation, since it has to send everything again and start a new thread when the old one is gone.